**Suppose my agent already has ten workflow runs open and tries to kick off an eleventh. Does it get queued?**

It is refused. A Claude Managed Agents (beta) session allows 10 open dynamic workflow runs at once by default, and idle runs count toward that number. At the limit, no run is created, the agent's tool call gets an error, and a `workflow_run.error` event reports it with these fields:

```
workflow_run_id: null
error.type: "max_workflow_runs_error"
```

The ID is null because there is no run to point to. The cap covers only runs open at the same moment: over the session's whole life the number of runs is unlimited, so new starts have room again once earlier runs end.